The Tableau plugin for Claude includes three workbook tools, according to its listing in the Claude marketplace:

- `list-workbooks`
- `get-workbook`
- `delete-workbook`

The first name is plural and the other two are singular. Their verbs are list, get and delete. The three tools are part of a set of 24 shown on the listing for the plugin, which is made by Tableau.